**Someone on my team created a webhook and a new workspace last week on Claude Platform on AWS. Our CloudTrail trail has default settings. Any chance those changes were logged?**

Yes, provided the requests went through the AWS gateway. Both kinds of operation are classified as Management events, the category AWS CloudTrail logs by default. On Claude Platform on AWS, that category covers seven groups of operations:

- workspace
- external key
- telemetry destination
- compliance
- vault
- webhook
- rate limit increase request

Inference, batch, file and several other operations fall outside this list. They are Data events and need their own logging configuration. Claude Console requests that reach Anthropic directly, without passing through the gateway, can't be captured by CloudTrail at all.